A weather lookup might break because the location it received matches no known place. The application still owes Claude a tool result, and that result should explain what went wrong in a message with useful detail. Given such a report, Claude will typically acknowledge the problem and either attempt another approach or ask for clarification. On the Claude API, the failure is marked by adding this field to the `tool_result` alongside the error message:

```json
"is_error": true
```